After a reorganization at a manufacturing company, Kofi, a data steward, faces hundreds of datasets with missing owners, no labels and empty descriptions. Editing them one by one would take weeks. DataHub's listing in the Claude marketplace says that DataHub's MCP server can apply tags, glossary terms, owners and descriptions at scale. This is metadata, the information that describes data rather than the data itself. The server's metadata-editing tools include:

```
add_tags
add_terms
add_owners
add_related_terms
add_structured_properties
remove_domains
```

Five of these six tools add information, and remove_domains is the one that removes it. Kofi can add the DataHub plugin to Claude so that an AI agent has these tools for the cleanup.